To seed a demo environment, a QA engineer at a retail software vendor asks Claude Sonnet 5.5 for an enormous fake product catalog. The full file runs to about 250k tokens, so her script requests it in pieces and glues them together overnight.

The pieces exist because the synchronous Messages API limits Claude Sonnet 5.5 to 128K output tokens. An overnight job doesn't need an immediate reply, and the Message Batches API allows up to 300k output tokens for this model when the request carries this beta header value:

```
output-300k-2026-03-24
```

The feature is in beta and applies to batches only. The same header raises batch output to 300k on Claude Opus 5.5, Claude Opus 5, Claude Sonnet 5, Claude Haiku 5.5, Claude Opus 4.8, Claude Opus 4.7, Claude Opus 4.6, and Claude Sonnet 4.6.